**A score of 9, 2, 2 and 1 across 14 differences**

Nine of 14 material differences went to the rulebook-guided port, two went to the independently written port, two were judged defensible either way, and in one both ports were wrong. Those numbers came from comparing Translation A (rulebook) with Translation B (scratch baseline), two TypeScript versions of toml 0.10.2's `encoder.py`. The comparison is the difference report kept under `examples/run1-toml` in Anthropic's code-migration-kit-with-claude-code repository, among the artifacts saved from the first time the kit was dogfooded.